An offboarding spreadsheet at a boat-charter company has one row for an abandoned Claude trial: "remove encryption key." The developer who built the trial's booking assistant wonders whether one click finishes the job.

The row covers two things. Under customer-managed encryption keys (CMEK), the key itself sits in the company's key management service (KMS), and Claude stores a record that points to it. Each is deleted separately, with its own effect.

The record goes away through **Delete encryption key** in the Claude Console. That option works only while no workspace, archived ones included, uses the key, and it can't be undone. The key goes away in the KMS, and afterward Anthropic can't recover the data it protects, because Anthropic holds no copy of the key. The developer splits the row into two and notes which system each half belongs to.